**Self-test: setting up workload authorization grants**

These questions cover operator setup of workload authorization grants, the beta feature that lets a self-hosted Claude Managed Agents server get an OAuth access token for each agent.

**1. You list agents through the API. The `info`-level log shows the `/v1/agents` `request` line with status `200` and a `workspace` field. May you go on to allow hosts?**
No. You may continue only when the status is `200` and there is no `workspace` field. With the field present, the standard steps can open other hosts. Stop, and see the rules for `config.mcp.allowed_hostnames` in the documentation in your release's archive.

**2. The line doesn't appear at all. Is that a pass?**
It isn't. A missing line or a different status means you fix the call or the log level and try again.

**3. What is wrong with `login.example.com` as an entry in `mcp.allowed_hostnames`?**
It has no port, so it allows every port. Name each port in use, as in `login.example.com:443`.

**4. You add a new private host and you control its DNS records. Where else does it go?**
List its name under `mcp.private_hostnames` too, this time without the port.

**5. A teammate adds the authorization server's token endpoint to `agent_identity.direct.audiences`. Do you accept the change?**
Reject it. An MCP server could offer an agent token there as a grant, so every token endpoint stays out of that setting.

**6. After the restart, one server logs only `cma-server listening`. What is missing?**
Each server must also log your `mcp.allowed_hostnames` list and `workload authorization grants are signed`.